Two requests to Claude Opus 5.6 can take different amounts of time, because actual latency depends on three things: how long the prompt is, how long the output is, and how much thinking effort is used. The Moderate label attached to Claude Opus 5.6 doesn't fix a duration for either request. It is a comparative latency rating, which describes the model's position relative to the other models in the current Claude lineup.